Infobip Message is a listing in the Claude Marketplace that lets users send messages through Infobip while working in Claude. It covers four messaging channels: SMS, RCS, MMS, and Viber. The listing sums up its own function in one line, "Send SMS, RCS, MMS, and Viber messages through Infobip in Claude", and offers an "Add to Claude" link. Its page is at claude.com/marketplace/plugins/infobip-message.